Claude Haiku 5.5 accepts system context added partway through a Claude Managed Agents session, as do Claude Sonnet 5.5 and later and Claude Opus 4.8 and later. Claude Sonnet 5 does not. The feature gated this way is the `system.message` event, and the gate applies to the agent's primary model. Sending the event to an agent whose primary model lacks support fails validation, and the error returned is `model_does_not_support_mid_conversation_system`.